Copying a long prompt and tool list into every request has become tiresome for the maker of an escape-room hint system. She would rather save that setup once and point to it by ID. Her studio hasn't settled on where it will buy access to Claude, so she wants to know which routes offer this.

What she describes is an agent configuration, provided through the Managed Agents API. An agent bundles the model, system prompt, tools, MCP servers and skills into a reusable, versioned resource that each session references by ID. Claude Managed Agents is available in Beta on four platforms: the Claude API, Amazon Bedrock, Claude Platform on AWS, and Claude Models on Google Cloud (Anthropic managed). The required beta header is `managed-agents-2026-04-01`. On Amazon Bedrock, some agent configuration behavior works differently, which she should check before choosing it.